**Split panes when available, one terminal otherwise**

Out of the box, the teammates of an experimental Claude Code agent team all share your main terminal, which is called in-process mode. You can have Claude Code choose by terminal instead: a separate pane per teammate whenever you launch it in tmux or iTerm2, and the in-process layout anywhere else. That behavior comes from putting this in `~/.claude/settings.json`, which sets `teammateMode` to `"auto"`:

```json
{
  "teammateMode": "auto"
}
```